**Q: We already use the Claude app. My understanding is that the "Meet Claude Duet" webinar was meant to explain how Duet is different from it. Is that accurate?**

Yes, that comparison was on the agenda. Anthropic's webinar "Meet Claude Duet: Your Proactive Agent for Work," scheduled for Dec 17, 2026, listed how Claude Duet differs from the Claude app among its topics, along with an explanation of what a proactive agent is. The session also planned a walkthrough of how to use Claude Duet alongside other Claude products. Claude Duet is Anthropic's app for busy professionals, in which Claude acts as a proactive agent and comes to the user first.